Tomás is writing a small helper function for his logistics company that looks up an environment in the Claude API. He has drafted a JSON request body with the ID inside it and is unsure what other inputs the lookup expects.

The ID does not belong in a body. The beta Get Environment endpoint of the Claude API, `GET /v1/environments/{environment_id}`, has exactly one path parameter, `environment_id`, and its type is string. It replaces the placeholder in the URL:

```bash
curl https://api.anthropic.com/v1/environments/env_011CZkZ9X2dpNyB7HsEFoRfW \
    -H 'anthropic-version: 2026-10-21' \
    -H 'anthropic-beta: managed-agents-2026-04-01' \
    -H "Authorization: Bearer $ANTHROPIC_API_KEY"
```

Tomás declares his function's argument as a string and appends it after `/v1/environments/`.